# How to restrict who can use Claude Tag in your Slack workspace

A single toggle decides who in a connected Slack workspace can use Claude Tag at all. You must be an Owner of your Claude organization to change it.

1. Go to **Claude's access > Channels > Slack** at claude.ai/admin-settings/claude-tag/channels/slack.
2. Open the **Advanced** tab.
3. Find the **Access** group and turn on the toggle. Its label depends on your plan.

| Plan | Toggle label | Who can use Claude when it is on |
| :- | :- | :- |
| Enterprise | **Restrict to roles with Claude Tag access** | Members with a connected Claude account in your organization whose role grants the **Claude Tag in Slack** capability |
| Team | **Restrict to your organization** | Slack users with a Claude account in your organization |

The setting covers channels and DMs alike, so the same toggle restricts both. One exception applies on the Team plan: the toggle doesn't always require sign-in in Slack Connect channels.

## If step 3 shows a dropdown

Some organizations see the earlier **Members** dropdown, with three options, where the toggle would be. It stays as long as the organization's stored choice matches neither the on state nor the off state. Two cases cause this. An Enterprise organization may have chosen **Open to any organization member**, which is now marked deprecated. A Team organization may still be restricted by role from an earlier Enterprise plan. In either case, switch to one of the toggle's two states. The toggle then takes the dropdown's place, and the deprecated option is no longer offered.